Removing a batch of chats on an Android device starts with a long press, which selects the first chat; each further chat is added with a tap. A Claude Free or Claude Pro user reaches the list through the side menu, using whichever of "Chats," "All chats," or "View all" is shown, with "Search" as the fallback when none is. Once the selection is made in Claude for Android, the trash icon followed by "Delete" at the confirmation prompt completes the job.